A customer service lead hears that some suspect valves belong to an order promised last week. Nobody has confirmed whether they left the building, and he wants the uncertainty recorded along with a way to end it.

The claude-for-manufacturing plugin's nonconformance report (NCR) contract uses `escape_possible` for this. An escape means suspect parts at or past a customer. The field is true when `escape_occurred` is false only because a customer location is `checked: false` (not verified), and the evidence makes shipment plausible. Such evidence is orders for the suspect parts promised before today, a shipped or partly fulfilled status, or a customer named on the NCR.

`verify_shipment_action` is then required: the named check that settles whether parts shipped. The contract's example reads "Confirm in NetSuite or with shipping whether any of WO-88412/413/414 shipped on Example Hydraulics's 7 and 19 Sep orders".